**Q: Does the Brand Voice plugin's guideline document deal only with style, or does it also cover what we actually say about our product and rivals?**

It covers messaging too. The guideline template in Tribe AI's Brand Voice plugin for Claude Cowork includes a Messaging Framework with three parts. The first is the primary value proposition, a core value statement in one sentence, followed by the variations observed and the document each one came from. The second is a set of key message pillars, the named themes the brand returns to. The third is competitive positioning, which states how the company differentiates against each named competitor and adds a "vs. Status Quo" line explaining why change is worth it.